Restricting the web fetch tool of a Managed Agents agent on Amazon Bedrock to a fixed set of hosts is done with a list of domain names. A URL qualifies when its host matches a listed domain or is a subdomain of one, and other URLs are not fetched. The Anthropic Terraform provider names this list `allowed_domains`, in the `web_fetch` config of `anthropic_beta_bedrock_agent`. Using it rules out setting `blocked_domains` alongside it.

```terraform
tools = [{
  agent_toolset_20260401 = {
    configs = [{
      web_fetch = {
        enabled         = true
        allowed_domains = ["docs.example.com"]
      }
    }]
  }
}]
```